Dana runs the backend of a customer-support tool built on Anthropic's Messages API. She picked her budget while testing with a handful of sample tickets, and now that real customers write in, she has no idea whether that guess fits what the model's reasoning actually costs.

According to Anthropic's changelog, the response field `usage.output_tokens_details.thinking_tokens` lets developers see what thinking costs on real traffic and tune their budget from that. The field works for this purpose because it reports how many of the billed output tokens in a response were thinking tokens.

Dana records the value from her production responses, reviews the counts across actual tickets, and adjusts her budget based on those measurements. One condition affects her setup: for requests she streams, the breakdown arrives only on the final `message_delta` event, so she reads it there.